Voice dictation in Claude Code, which transcribes spoken prompts into the prompt input, lists a local microphone among its requirements. Two kinds of session are ruled out as a result: the feature does not work in cloud sessions, and it does not work in SSH sessions. A user who wants to dictate with `/voice` has to run Claude Code on the machine that has the microphone.